A public library's catalog assistant is getting an interlibrary-loan action. The developer planned to wait until every open patron conversation had ended, so that none would lose Claude's earlier reasoning.

Waiting is unnecessary. Preserved thinking on the Claude API checks replayed `thinking` blocks against the request prefix, which includes the tool set, yet a new tool marked `defer_loading: true` can join without invalidating them, provided nothing has referenced that tool yet.

```python
tools.append({
    "name": "request_interlibrary_loan",
    "description": "Request a title from a partner library.",
    "input_schema": loan_schema,
    "defer_loading": True,
})
```

Keep at least one non-deferred tool in `tools` (a tool search tool counts), and never put `cache_control` on a deferred definition. For future features, a tool already known at the first request belongs in `tools` with `defer_loading: true` from the start, to be shown later by reference.